**The five-phase plan for UI state in the Claude Agent SDK email agent demo**

The email agent demo in anthropics/claude-agent-sdk-demos includes an undated design proposal, the UI State and Components Specification. It describes persistent, structured data ("UI state") that React components render in the chat. Every box in its implementation checklist is unchecked, so it reads as a plan rather than a record of finished work.

Phase 1, Core Infrastructure, calls for a `UIStateManager` class with get and set operations, file-based discovery of templates in `ui-states/`, hot reload for those templates, and GET/PUT HTTP endpoints for UI state. A template declares one kind of state in TypeScript and is exported from its file under the name `config`:

```typescript
interface UIStateTemplate<T = unknown> {
  id: string;
  name: string;
  description?: string;
  initialState: T;
}
```

Only `description` is optional, and the generic `T` types the starting data.

Phase 2, Component System, adds a `ComponentManager` class and the same style of file-based discovery for `components/`.

Phase 3, WebSocket Integration, covers broadcasting UI state templates when a client connects, UI state update messages, a broadcast of component templates, component instance messages, and handlers for component lifecycle and component actions.

Phase 4, Frontend, lists a custom component loader, a UI state subscription system, a component renderer in chat, interactive component actions and a component panel system.

Phase 5, Examples, plans three implementations (financial dashboard, package tracker and task board) along with documentation and tutorials.